**I've been treating the outcome rubric in Claude Managed Agents as a file-format checklist and nothing more. Can it judge the substance too?**

Yes, one rubric can cover both. In Claude Managed Agents (beta), the rubric is the markdown set of criteria that the grader applies to the agent's artifact, and those criteria can address what the work says as well as how it is delivered.

A rubric for a DCF (discounted cash flow) model shows the mix. "Terminal growth rate does not exceed long-term GDP growth" and "COGS and operating expenses are modeled separately" examine the financial content. "All figures are in a single .xlsx file with clearly labeled sheets" examines the deliverable's format. The grader scores each of these lines independently.